**Q: My old code sends `computer-use-2025-01-24` as a beta header. Is computer use on the Claude API still beta, and is there an older browser tool I should migrate from as well?**

Computer use now has a stable version, `computer_toolset_20260801`, which needs no beta header. It succeeds two beta versions, each paired with its own header:

- `computer_20251124` uses `computer-use-2025-11-24`.
- `computer_20250124` uses `computer-use-2025-01-24`.

Those beta versions are still available on the models listed for them, and support varies by version, so check your model before switching.

The browser use tool has no earlier version to migrate from: `browser_toolset_20260801` is its first, and it needs no beta header either. Both new types are client toolsets, where one `tools` entry declares a fixed set of member tools that your application runs.